# Design note: an inventory command for Managed Agents sessions

**Goal.** Our command-line tool needs a command that prints one line per resource for a Managed Agents session. The Claude API provides the data through List Session Resources, `GET /v1/sessions/{session_id}/resources`, which is in beta.

**Request headers.** Three optional headers are accepted. `anthropic-version` and `anthropic-workspace-id` are strings, while `anthropic-beta` is an array of AnthropicBeta values. Our configuration mirrors those shapes, with two string settings and one list. The version defaults to `2026-10-21` and the list to `managed-agents-2026-04-01`, the values in Anthropic's example calls. The workspace header is sent only when its setting is filled in.

**Page size.** The command leaves out the `limit` query parameter, because omitting it returns all resources. A flag can set it for callers who want smaller pages, and the tool rejects values above 1000, the maximum.

**Output per resource type.** The formatter branches on each entry's `type`, based on the two types in Anthropic's example response.

For `"type": "file"`, it prints the `file_id` and the `mount_path`:

```
file  file_011CNha8iCJcU1wXNR6q4V8w  /uploads/receipt.pdf
```

For `"type": "github_repository"`, it prints the `url`, the contents of the `checkout` object and the `mount_path`. With a checkout of `{"name": "main", "type": "branch"}`, the line reads:

```
github_repository  https://github.com/example-org/example-repo  branch:main  /workspace/example-repo
```

**Fallback.** Our sample covers only these two types, so the formatter prints the raw JSON of any entry whose `type` it doesn't recognize instead of dropping that entry.